**`mcp_tools_enabled` update (Compliance API)**

`mcp_tools_enabled` marks an entry in the `updates` array of a `claude_user_settings_updated` activity from the Claude Compliance API (`GET /v1/compliance/activities`). The entry records a change to the user's MCP tools setting. Its `previous_value` and `current_value` are optional maps of booleans, or null, giving the setting immediately before and after the change. When the activity's `organization_id` is null, both values are always null: the change is recorded, but its values are not returned.

```json
{
  "type": "mcp_tools_enabled",
  "previous_value": null,
  "current_value": null
}
```